The Claude API reference documents every API resource that the `ant` CLI exposes. It covers endpoint-specific parameters, request fields and response schemas. That makes it the place to look up what a command such as `ant messages create` accepts in its request and what shape the response has. For a list of the resources in the terminal, `ant --help` is the local counterpart.